**What does Anthropic's legal webinar show Claude doing in Word and Outlook?**

It shows a workflow with two steps, one in each application. In Anthropic's on-demand webinar "How legal teams can get started with Claude," the first step takes place in Word, where counterparty paper, meaning a document drafted by the other side, is reviewed with tracked changes. The second step moves to Outlook, where the reply is drafted. Anthropic names Word and Outlook as examples of tools that legal teams already use. The session lasts 45 minutes and is led by Robert Mahari, Anthropic's Head of Claude for Legal.